**Creating, checking and deleting organization invites from Rust**

An organization invite can be created, looked up, listed and deleted through the Anthropic Rust SDK, but the SDK has no method that updates one. Creation is `POST /v1/organizations/invites` and lookup is `GET /v1/organizations/invites/{invite_id}`; both produce an `OrganizationInvite`. A `GET` on `/v1/organizations/invites` produces `Page<OrganizationInvite>`, and `DELETE /v1/organizations/invites/{invite_id}` produces `InviteDeleteResponse`. The matching methods are `create(InviteCreateParams)`, `retrieve(InviteRetrieveParams)`, `list(InviteListParams)` and `delete(InviteDeleteParams)` on `client.organization().invites()`.

```rust
// InviteListParams -> Page<OrganizationInvite>
client.organization().invites().list(list_params).await
// InviteDeleteParams -> InviteDeleteResponse
client.organization().invites().delete(delete_params).await
```